**Which one wins if my shell has both an access token and `ANTHROPIC_API_KEY`? I figured the token would.**

The API key wins. With both set, the SDK and the `ant` CLI send the key, so the token never reaches the Admin API. That matters for sensitive actions, the requests that can change access, weaken protections or move data in a Claude Console organization. API keys can't perform them by default, so your request can fail with a 403 and the code `api_key_sensitive_actions_disabled` even though you have a valid token.

Clear the variable before you send the request:

```bash
unset ANTHROPIC_API_KEY
```

Then retry with only the access token in place.